A developer who wants one view of Zoom Video SDK consumption, which is billed in participant-minutes, can start from a sample that returns four groups of data. `currentMonth` holds this month's figures, `projection` holds the forecast, `previousMonth` holds the comparison and `topSessions` holds the heaviest sessions. That sample is the async JavaScript function `getUsageDashboard()`. It appears in the partner-built Zoom plugin for Claude, in the guide titled Minutes Calculation for Billing, stored in anthropics/knowledge-work-plugins at `partner-built/zoom-plugin/skills/general/use-cases/minutes-calculation.md`.

```javascript
const dashboard = await getUsageDashboard();
// dashboard.currentMonth, dashboard.projection,
// dashboard.previousMonth, dashboard.topSessions
```